**One model, two very different caching multiples**

Claude Sonnet 5.5 cost 3.1 times as much uncached on SWE-bench Pro, yet 7.3 times as much uncached as a small bug-triage agent. Claude Opus 5.5 showed 3.3 times on SWE-bench Pro, and Claude Haiku 5.5 showed 1.7 times on short Claude Managed Agents sessions. All four are Anthropic-internal, directional figures for average token cost per task at default effort. The size of the prompt caching saving depends on how many turns a task takes, because a brief loop has less context to read again.